# How to connect Claude Desktop to a Claude apps gateway

A Claude apps gateway is the server that you start with `claude gateway --config /path/to/gateway.yaml` to handle sign-in, inference routing and policy for Claude Code. An organization that also deploys Claude Desktop can serve both clients from this one gateway.

**1. Check the gateway version.** The `/user/bootstrap` endpoint that Claude Desktop uses needs Claude Code v2.1.203 or later on the gateway server.

**2. Opt the policy in.** The endpoint answers 404 to any user whose matching policy lacks a `desktop` key. An empty block is enough, and placing it on the `match: {}` base layer opts in every policy that inherits from that layer:

```yaml
managed:
  policies:
    - match: {}
      desktop: {}
```

The gateway reads `gateway.yaml` once, at startup, so restart it after the edit.

**3. Point Claude Desktop at the gateway.** In Claude Desktop's managed configuration, set `bootstrapUrl` to `<listen.public_url>/user/bootstrap`, where `listen.public_url` is the public URL in `gateway.yaml`. Claude Desktop works out the OAuth issuer from this URL, runs the gateway's device-code sign-in, and takes its configuration from the response.

Keep `bootstrapUrl` out of the policy's `desktop` block. That block accepts settings from Claude Desktop's managed configuration reference as flat key names, but the gateway rejects at boot any key that Claude Desktop reads only from MDM or local files, and `bootstrapUrl` is one of them.

**4. Confirm in the audit log.** Sign in from Claude Desktop and look for the request. The gateway logs each bootstrap request as either `desktop_bootstrap.serve` or `desktop_bootstrap.denied`.